# Worked example: two Remote Control errors on one resumed conversation

Priya uses Claude Code on a Max plan and follows long tasks from her phone with Remote Control, the feature that links the Claude mobile app or claude.ai/code to a session on her laptop.

On Monday she picks up Friday's conversation:

```bash
claude --continue
```

Claude Code prints `Previous session is unavailable — run /remote-control to start a new one`. It could not restore the Remote Control session from Friday, and it halted there instead of opening another one unasked. The same text can follow `claude --resume` or an automatic reconnection after a disconnect. Her local session is still usable.

She types `/remote-control` to get a new Remote Control session under her current login. Because she has not restarted Claude Code since the message, she knows the conversation's earlier messages will be left out of that new session.

This time a different error appears: `Remote Control got an unexpected server response`. The Remote Control server accepted the request, but its reply came in a form that her installed version of Claude Code couldn't read. That failure occurs while creating the remote session or fetching its credentials.

The fix for this one involves an update. Priya exits Claude Code and runs two commands in her shell:

```bash
claude update
claude --continue
```

The first updates Claude Code, and the second brings the conversation back. At the Claude Code prompt she runs `/remote-control` once more to reconnect.